**Q: Our admin set up a GHE instance last month. What GHE-related events can I pull from the Compliance API, and does it log anything when a webhook fails its check?**

A: The activity feed at `GET /v1/compliance/activities` has six GHE types. Three are admin actions on a configuration: `ghe_configuration_created`, `ghe_configuration_updated` and `ghe_configuration_deleted`. Two concern individual users: `ghe_user_connected` when a user connects to a GHE instance, and `ghe_user_disconnected` when a user disconnects from one. The sixth answers your webhook question: `ghe_webhook_signature_invalid` is recorded when webhook signature validation fails. To list just those failures:

```
GET /v1/compliance/activities?activity_types[]=ghe_webhook_signature_invalid
```